**The `tags` argument of `projects.tags.update`**

`tags`, passed to `client.beta.organization.apps.projects.tags.update` in the Python SDK, maps tag key names to the values to set or change on a claude.ai project. The call belongs to the beta Admin API for Claude Enterprise project tags. Reports count a tag only from the time it is set, so make the call before work begins in the project.

```python
import anthropic

client = anthropic.Anthropic()

project_tags = client.beta.organization.apps.projects.tags.update(
    "claude_proj_01KGp4eZNug9ri4kE35RSppq",
    tags={"cost_code": "CC-4410", "team": "research"},
)
```